**What would it take to give an agent a one-sentence request and leave it running without me? Does cwc-long-running-agents cover that?**

It lists two relevant patterns as a next layer beyond its shipped primitives, both covered in depth in Anthropic's article Harness Design for Long-Running Application Development.

The **planner agent** is a first session that expands a one-line ask into a `BUILD_PLAN.md`, which the loop then runs against.

The **unattended loop** caps session length and has an outer script start the next session, cycling through pick next feature, build, evaluate and reset. The anthropics/cwc-long-running-agents README cites the `ralph-loop` plugin in the claude-plugins-official repository as a reference for this one.